Election night is three weeks off, and a regional newsroom's only developer is finishing a helper that answers reporters' questions about precinct maps and crowded results charts. Claude Fable 5.1 would read them better if it could look closer, but operating a container is more than he can take on before the deadline.

For this constraint, the fitting choice is an image-cropping tool by itself. The model picks a region, and the tool hands back that region cropped and enlarged, so Claude Fable 5.1 can examine specific details in more depth. A working definition is in the crop tool recipe at https://platform.claude.com/cookbook/multimodal-crop-tool.

The trade-off should be clear to him. The tool alone helps, while the full benefit comes from running Claude Fable 5.1 as an agent with a container that holds the raw images or videos plus basic libraries like PIL and OpenCV.